A card that mentions "your organization's launcher" in place of a working Code session can mean that Claude Desktop on 3P refused the Claude Code it was given. Claude Desktop accepts only certain versions, and it shows a card describing the trouble when another one runs. The cause is the Claude Code version run by the corporate launcher, the program the organization named to start Claude Code on macOS or Linux. That launcher is supposed to run the Claude Code engine at the path Claude Desktop passes, not another copy.